**Q: Our network team filters inbound traffic to the OpenTelemetry collector by source IP. What do they need to let through so that Cowork's cloud sessions can report in?**

They need to allow all of Anthropic's outbound IP addresses, not a subset. Monitoring events from Cowork sessions that run in the cloud come from Anthropic's servers, so a firewall that filters requests by IP address in front of the collector has to admit the full set. The collector must also be reachable from the public internet for these sessions, and it should require authentication with a credential that can only send events. Cowork monitoring is available on Team and Enterprise plans.